One engineer tries bucket registration with cURL, another uses the `ant` CLI, and a third writes it in Go with the Anthropic SDK. Do they need different kinds of credentials? No. Setting up customer-owned storage on Google Cloud Storage, under Claude Platform's Enterprise Frontier Safeguards beta, takes one kind of credential whichever tool sends the Admin API request. Each of them needs an account with the admin role and, from that account, an access token that carries the `org:admin` scope.